A freelance copywriter installs a tool to find a client's style guide and asks Claude to start looking. He has not yet linked a single drive, wiki or chat workspace, so there is nowhere to search.

The tool is Brand Voice, Tribe AI's plugin for Claude Cowork, and its discover-brand skill has an error-handling rule for this case. If zero platforms are connected, the skill tells Claude to inform the user of two things: which platforms the plugin supports, and how to connect them.

Discovery works by searching connected platforms for brand materials, so it has nothing to read without at least one connection. The platforms that the skill lists for searching are Notion, Confluence, Google Drive, Box, Microsoft 365, Figma, Gong, Granola and Slack. The copywriter should come away knowing what he can link and how to do it.